The wording `cannot be mixed with other content` identifies a rule of the Claude Messages API about `tool_reference` blocks: when a `tool_result` carries them, they have to be alone in its `content`. Text, an image or a document next to them makes the API reject the request with a 400 `invalid_request_error` before it calls Claude. To repair the request, delete every other block from that result and keep only the `tool_reference` blocks. A running result (`status: "running"`) or a late result (one that follows an earlier result of the same call) gets a different error, ``a `tool_result` that holds a `tool_reference` block``.